**Q: We're a confidential client with a proper back end, so PKCE is optional for us in Claude Platform OAuth, right?**

No. Claude Platform OAuth, which is in beta, requires PKCE (RFC 7636) on every authorization request, and the method has to be `S256`. With PKCE, your app sends a challenge with the authorization request and presents the matching `code_verifier` when it exchanges the authorization code.

Skipping either half fails. A missing PKCE challenge produces an `invalid_request` error. At the code exchange, a code that doesn't match the `code_verifier` produces `invalid_grant`, and that mismatch uses up the code. Configure your OAuth library to use PKCE with `S256` for all authorization requests to `auth.claude.com`.